**What decides the Claude API version when I call it from Java?**

*I'm drawing up our dependency upgrade plan and can't tell what controls the API version our `anthropic-java` client talks to. Is it always the latest one?*

Not necessarily the latest. Each request to the Claude API runs against an API version, and the Anthropic Java SDK ties that version to its own major version number. Your requests use whichever API version was current on the release of your SDK's major version. So in your plan, list a move to a newer API version as a major-version upgrade of `com.anthropic:anthropic-java`; that upgrade is how you adopt it. As a reference point, version 3.0.0 of the SDK was the first to use API version `2026-10-21`.